# Worked example: health badge versus error rate in Claude directory metrics

A remote MCP server published in the Claude directory gets two reliability signals in the developer portal, both part of the beta metrics. They treat errors differently. Take this hypothetical 30-day record of `tools/call` requests:

| Outcome | Requests |
| - | - |
| Succeeded | 9,250 |
| Turned away for authentication problems | 300 |
| Failed with a 5xx response or a timeout | 50 |
| Returned a tool result with `isError: true` | 400 |

**Tool calls (30d).** This card counts requests Anthropic received, not users. Retries and authentication rejections are in; protocol messages such as `initialize` and `tools/list` are out. The total is 10,000.

**Error rate (30d).** The numerator holds request-level failures plus results flagged `isError: true`: 50 + 400 = 450. The 300 authentication rejections are not errors here, yet they stay in the denominator. The rate is 450 / 10,000 = 4.5%, displayed with the most common error types.

**Health badge.** The badge looks at request errors, which include calls rejected for authentication problems and leave out errors a tool returns in its own result. That gives 300 + 50 = 350, or 3.5% of tool calls. The thresholds are **Healthy** at 2% or less over the last 30 days, **Worth a look** above 2%, and **Degraded** above 5%. This server reads **Worth a look**.

Had those 300 rejected calls succeeded instead, request errors would be 0.5% and the badge **Healthy**, while the error rate would remain 4.5%.